**Does Claude Fable 5.1 only beat Claude Fable 5 when effort is cranked up, or does the upgrade help at cheaper settings too?**

The gains appear across the effort levels, though they are largest at the higher settings. Effort is the control that balances intelligence, latency, and cost; on Claude Fable 5.1 it defaults to `high`.

The lower levels offer a different benefit. Claude Fable 5.1 at `medium` produces results that roughly match Claude Fable 5, at lower cost. A team whose quality bar is what Claude Fable 5 already delivered can therefore try `medium`, and possibly `low`. Treat "roughly match" as a reason to test: step down only on the tasks where your own evals show that quality holds.